When a passage in a Claude Academy lesson would be easier to grasp as a diagram, the feature to pick is Visualize. Testing oneself on a lesson passage is the job of Quiz me. Learners who want to chat with Claude and hear feedback on how well they understand the material use Knowledge checks. On a Team or Enterprise plan, all three depend on holding an eligible seat and on the organization having Claude in Academy turned on.